A restaurant chain's purchasing assistant is computing a slow demand forecast. In one response, Claude asks to pause and also to check a supplier's price. The developer's code paused first, so the price check sat unanswered for minutes.

With async tools on the Messages API, Claude pauses by calling the `wait` tool, and the application holds that call by leaving it unanswered. Hold it only if the response calls nothing but `wait`. In Python, with `calls` as the response's `tool_use` blocks:

```python
MAX_WAIT_SECONDS = 600  # the value declared as max_wait_seconds
limit = 0
if all(call.name == "wait" for call in calls):
    timeouts = [call.input.get("timeout_seconds") for call in calls]
    limit = min([MAX_WAIT_SECONDS, *(t for t in timeouts if isinstance(t, int))])
futures.wait(running.values(), timeout=limit, return_when=futures.FIRST_COMPLETED)
```

Here `running` maps `tool_use` ids to `concurrent.futures` futures. The hold ends when a running call finishes or the limit passes. A limit of 0 only collects calls that have already finished.